**I run operations at a small agency, and a colleague told me that Zingage only uses Claude to handle scheduling. Is that the whole of it?**

No, scheduling is one of five areas. Zingage, the AI-powered home care platform led by co-founder and CEO Victor Hunt, deployed Claude to automate scheduling, intake, billing, compliance, and crisis management. Anthropic's description of its webinar "From 0 to 1: How Zingage Built AI-Powered Home Care on Claude" calls Claude "the operational backbone for home care" in Zingage's deployment. The rollout covers 400+ agencies. All five workflows appear in the webinar's live demonstrations, which show Claude automating them in real time.